# Test plan critique: a smoke test that proves the wrong thing

A QA lead at a platform offering Enterprise Frontier Safeguards (EFS) on Claude Platform proposed this check for a new workspace with EFS on: "Once the bucket is in place, send one Messages API request of our own and one for each customer. Any success means that customer is approved. Retry any failure." Four parts need changing.

**The platform's own request.** Remove it. A platform shouldn't send its own requests through a workspace with EFS on, and doing so is one cause of approval refusals. Each customer request should carry an approved user profile ID, since lacking one is another cause.

**"Any failure."** The test has to tell failures apart. An approval refusal is a 400 error whose `error.details.error_code` is one of three values:

- `storage_not_approved`
- `human_review_exemption_not_approved`
- `access_transparency_not_approved`

**"Success means approved."** It doesn't. Some requests from unapproved user profiles might not be refused, so these errors can't be used to find such profiles. Those requests are still under EFS, and the workspace's bucket holds their safety data.

**"Retry."** That suits `storage_not_ready`, the 503 that Messages API requests can return after a workspace gets a bucket: wait a minute and try again, then verify the setup before real traffic starts. The other bucket error, `grant_required`, can appear when you register a customer's bucket with their user profile ID. It goes to the Anthropic account team, and the registration must not be retried without that ID.